# Comparing the two ID filters of `anthropic_beta_workspaces`

The `anthropic_beta_workspaces` data source in the Anthropic Terraform provider (public beta) can narrow its list of Workspaces by Workspace ID or by attached user profile. Both filters are optional lists of strings.

| | `ids` | `user_profile_ids` |
|---|---|---|
| Matches | Workspaces with the given IDs | Workspaces with one of the given user profiles (`uprof_...`) attached |
| Maximum entries | 100 | 10 |
| Empty list | Matches nothing | Matches nothing |
| Other rule | IDs of Workspaces the caller can't list are left out | `before_id` isn't accepted, so paging goes forward with `after_id` |

**Filtering by Workspace ID.** Naming a Workspace in `ids` does not guarantee that it is returned, because `include_archived` and `include_default` still apply. The first of these Booleans controls whether archived Workspaces appear, and the second controls whether the organization's default Workspace appears.

**Filtering by user profile.** This filter relates to the `user_profile_id` attribute on each returned item, which holds the ID of the profile attached to that Workspace or null when there is none. The attachment matters at request time: every inference request sent through a Workspace that has a user profile must name that profile.

**Limiting the count.** The number of items fetched is governed by a separate argument, `max_items`. A value of 0, or no value at all, means that all items are fetched.

**Labels.** Each item also carries `tags`, a map of user-defined string keys and values in which no key may begin with `anthropic`. Tags are a read-only attribute of the result, and none of the data source's optional arguments is a tag filter.